Take one AWS account that sends Claude traffic through Amazon Bedrock in three regions and is being prepared for zero data retention (ZDR) for its customers. It needs one access request, not three, because access is requested per account. The model check and the switch to retention mode `none` happen three times, once per region in use. An account without ZDR skips that regional work entirely. The per-account step is **Request access in AWS**, and the per-region step is **Check the models and set the retention mode**.